`reclaim_older_than_ms` lets the work poller of a Claude Managed Agents self-hosted environment re-claim items that remain leased to a dead worker. Its neighbor `drain` decides when polling ends: with it set, the poller stops once the queue is empty. This Python call uses both:

```python
async for work in client.beta.environments.work.poller(
    environment_id=environment_id,
    environment_key=environment_key,
    reclaim_older_than_ms=2000,
    drain=True,
):
    ...
```